**Q: We've made something similar before and have the model on file. How does the claude-for-manufacturing geometry estimate handle starting from it, and is the old model at risk?**

This is geometry path `B`: a drawing plus a different prior part whose model on file is named as the starting point. The prior model is opened, the drawing's changes are applied, and the result is saved as a new document. The prior model is never overwritten. The estimate's `origin` is `adapted_from_prior`.

Two cases go to path C2 instead, where the model is generated from the drawing. A new revision of the same part is C2. Where the prior model is unavailable, the line falls back to C2 and the estimate says so.